Someone who connects a personal Microsoft account to Claude (possible on Free, Pro, Max, and Ultra plans) can have it make changes in Outlook and OneDrive as soon as the connection is made. Someone on a work or school account depends on administrators, and should contact an Owner or Microsoft administrator when a needed action is unavailable. In the Microsoft 365 connector, these abilities to make changes are called write actions, and they are subject to per-user limits.